**"Some of Claude Science isn't available in this chat"**

When Claude tells you that part of Claude Science is unavailable in a conversation, open a new chat and make sure that it's a regular one. Try this too if Claude answers while ignoring the plugins of the Claude Science beta. The chat type to avoid is Incognito, since running code and creating files are both things Claude can't do there.